To summarize flagged activity, a property-valuation startup wrote a regular expression that pulls text out of Anthropic's stored message copies. It works for ordinary API calls. For the firm's appraisal agent, it returns filler sentences, finds no reply, and matches no customer account.

That agent runs in Claude Managed Agents sessions, and Enterprise Frontier Safeguards (beta) records such messages differently in a Transcript, the JSON copy of a message in a Safety Case. Here `request.model` is `claude-managed-agents` and `response` is `null`. The field `request.metadata.user_id` carries the session's ID (`sesn_...`), not the startup's own user ID, which explains the failed account lookup.

The script should branch on `request.model` and treat `user_id` as a session ID for these files. It shouldn't parse `request.messages` at all, because that field holds placeholder text whose wording can change.